**Q: I usually glance at the plan Claude Code gives me and approve it. Fixing things afterward seems quicker than fussing over a plan. Am I wrong?**

You have it backward. Iterating on a plan is much faster than letting Claude run, hoping for the best, and cleaning up the mess later. Plan mode in Claude Code has Claude research your code without editing source files and then hand you a plan, and that plan deserves a real read instead of a skim. A more thorough plan means fewer surprises once Claude starts executing. When you notice something off or missing, ask Claude to add it where you want it.